**`deployment/cma-dispatcher` as the first place to look after a migration**

`deployment/cma-dispatcher` runs the dispatcher, which gives each self-hosted Claude Managed Agents session its own sandbox pod. Read its log when a session can't run a command after the GKE move to the Agent Sandbox `v1beta1` API:

```bash
kubectl -n cma logs deployment/cma-dispatcher
```

Order matters if a self-hosted Managed Agents upgrade is also under way. Complete the upgrade's "Start the new release" part, including its `helm upgrade` for each sandbox chart that you neither switched nor reinstalled, before you test the sessions.